**Synthesizing an Agent Skill from project artifacts**

Synthesis creates an Agent Skill by feeding a body of existing knowledge into an LLM and asking it to produce the skill. The material should be project-specific, not a generic reference. Take a data-pipeline skill: a version built from a team's actual incident reports and runbooks will outperform a version built from a general "data engineering best practices" article, because it captures that team's schemas, failure modes and recovery procedures.